Eight Claude models refuse a request that obliges them to call a tool: the 5.1 and 5.2 versions of Claude Fable and Claude Mythos, and the 5.5 and 5.6 versions of Claude Opus and Claude Sonnet. It doesn't matter whether the request demands one particular tool or any tool at all, and counting tokens with `count_tokens` or submitting through Batches fails the same way. The Claude API's 400, `tool_choice: type "tool" and "any" are not supported for this model.`, points at the two settings responsible: `{type: "tool", name: ...}` and `{type: "any"}`.